**I'm new to desktop rollouts. Does anything need changing at the firmware level for Claude Desktop on Windows, or is it all handled inside Windows?**

One firmware setting matters: hardware virtualization must be switched on for each device. On x64 devices, that means Intel VT-x or AMD-V. Claude Desktop for Claude for Government runs a dedicated virtual machine on the device, which Cowork (the agentic workspace in Claude Desktop) uses for the shell commands Claude issues and which Advanced file analysis in Chat also uses. The firmware setting is a separate requirement from the Virtual Machine Platform optional feature that you enable in Windows, so confirm both when you prepare the fleet.